**Q: Claude Code hook with matcher `"bash"`. It shows up in `/hooks`. Never fires. Why?**

Capitalize it. Claude Code compares a hook's `matcher` against tool names case-sensitively, and the tool names start with a capital letter: `Bash`, `Edit`, `Write`, `Read`. A lowercase `"bash"` matches nothing, so the hook is loaded and visible in `/hooks` but never triggers.

```json
"matcher": "Bash"
```

A misspelled tool name has the same effect and fails silently, so check the spelling while you are there. After you save `settings.json`, the running session picks up the change following a brief delay, and no restart is needed.